During long sessions, a QA engineer named Diego keeps a scratch file of failing test output and pastes it back whenever Claude Code summarizes the conversation. He would rather say in advance which details matter.

That summarizing step is called compaction, and Claude Code accepts instructions for it. Text added after the `/compact` command tells Claude what to preserve:

```text
/compact Focus on code samples and API usage
```

Diego cares about the same things every time, so he can also customize compaction in the CLAUDE.md file at the root of his project:

```markdown
# Compact instructions

When you are using compact, please focus on test output and code changes
```

The command carries the instructions he types at that moment, while the CLAUDE.md entry keeps his preference with the project.